"Do we still need the retry counter?" asks a new hire reading a Go market-briefing generator. The old code watches for responses in which Claude has stopped partway, sends the conversation again and counts how many times it has done so.

That code handles `pause_turn`, the stop reason the Claude API returns when a server-side tool hits its iteration limit and the request must be re-sent to continue. In a manual loop, the developer checks for it personally:

```go
if resp.StopReason == anthropic.StopReasonPauseTurn {
    // re-send to continue
}
```

If the briefing generator moves to the Anthropic Go SDK's tool runner (`BetaToolRunner`, in beta), the branch and its counter can go. The runner resumes a `pause_turn` by itself, so there is no resume logic to write. Any part of the service that stays on a hand-written loop keeps its check.